**Adding agent sessions to a traced Claude app on Microsoft Foundry**

*Tracing our Messages API calls on Microsoft Foundry is the plan for this sprint. Next quarter we'd like to try Managed Agents, and I assumed the same OpenTelemetry support would just carry over. Does it?*

This sprint's plan is supported, but don't count on the carry-over. On Microsoft Foundry, OpenTelemetry is available for the Messages API with any Claude model you choose. Managed Agents isn't among the APIs listed with OpenTelemetry support on Foundry, and picking a different model doesn't change that. For traces of Managed Agents sessions, the platforms that list support are the Claude API, Claude Platform on AWS, and Claude Models on Google Cloud (Anthropic managed).